Order backlog, inventory turns and production capacity are among the figures a data pack collects for a manufacturer, together with capacity utilization % and two measures broken out by product line, units produced and gross margin. Revenue and costs take currency format, utilization is shown as a percentage, and units and capacity are plain numbers with no $ sign. Anthropic's datapack-builder skill, part of the investment-banking plugin in the financial-services GitHub repository, sets this list for Manufacturing/Industrial companies.